**How does LegalZoom's plugin for Claude show which parts of a contract are risky?**

It uses a RED/YELLOW/GREEN risk framework. The LegalZoom plugin reviews a contract with an automated risk assessment, and in doing so it identifies critical clauses and potential issues under that three-color scheme. When a matter calls for professional expertise, the plugin connects you to LegalZoom's network of licensed attorneys; that connection runs through its attorney-assist skill, which needs a LegalZoom Business Attorney Plan. According to the marketplace listing, the AI analysis carries confidence scores and disclaimers saying that it is not legal advice.